A security analyst maintains long chains of automated steps for handling alerts, and each new scenario means building another chain before the team sees any benefit. She asks whether the branching logic could be decided while the job runs.

Tines took that approach, according to Anthropic's guide "Building Effective AI Agents." Tines is a workflow orchestration and automation platform for security and IT teams, and it built agentic workflow systems with Claude. An agent is a language model system that directs its own processes and tool use. The guide reports that the Tines agents dynamically handle workflow logic during execution, and that this collapses complex multi-step security operations into single-agent operations. It says the change corresponds to a 100x time-to-value improvement. The part that speaks to her question is the timing: the agent handles the logic during execution.